When a product number shifts, the team needs to know which part of the metric changed, what explains the change, and which release is responsible. A product team can have Claude Cowork work through those questions and deliver a written explanation with supporting charts. Claude Academy teaches this as a 10-minute workflow in its Product category, under the title "Metrics deep-dive to narrative."